**Q: Five of our people asked for the same connector in claude.ai, but the Connectors API shows one record, and I can't find an `id` on it. Is something broken?**

Nothing is broken. A Connector Request gathers all the requests that your organization's members make for one connector in claude.ai's connector directory. There is one per directory connector that a current member has asked for, so five people asking for the same connector produce a single record in `GET /v1/organizations/connector_requests`.

That record has no ID of its own. You identify it by `directory_connector.id`, the ID of the directory connector it concerns, so use that value as the key if you store these records. The Connectors API is in beta and available to Claude Enterprise organizations only.